**`stop_reason: "pause_turn"`**

`pause_turn` is a `stop_reason` value in the beta Claude Messages API. It indicates that the API paused a long-running turn. To continue, send the response back as-is in another request. In practice the response's content goes at the end of `messages` in an `assistant` message, and that request also sends the resumption token or disables `resumption`.

```json
"stop_reason": "pause_turn"
```